**Pattern Combinations in plugin-dev's hook reference**

"Pattern Combinations", in the hook patterns reference of Anthropic's plugin-dev plugin for Claude Code, shows several hook patterns in one configuration for multi-layered protection and automation. The example has two PreToolUse prompt hooks, one for file write safety and one for bash command safety, a Stop prompt hook for tests and build, and a SessionStart command hook running load-context.sh.

```json
{
  "PreToolUse": [
    {"matcher": "Write|Edit", "hooks": [{"type": "prompt", "prompt": "Validate file write safety"}]},
    {"matcher": "Bash", "hooks": [{"type": "prompt", "prompt": "Validate bash command safety"}]}
  ],
  "Stop": [
    {"matcher": "*", "hooks": [{"type": "prompt", "prompt": "Verify tests run and build succeeded"}]}
  ],
  "SessionStart": [
    {"matcher": "*", "hooks": [{"type": "command", "command": "bash ${CLAUDE_PLUGIN_ROOT}/scripts/load-context.sh"}]}
  ]
}
```